Code that groups a Claude Enterprise organization's add-in sessions by app has one case it cannot settle from the product identifier. Values of `product_surface` such as `office_agents/word` or `office_agents/google_docs` name an app, but one value names neither the app nor the vendor: it can come from Claude for Microsoft 365 or from the Google Docs, Google Sheets, and Google Slides add-ins (beta coverage). In the Compliance API, that value is `office_agents` alone.